**Worked Example: A Teacher Checks Whether Claude for Teachers Fits a Planning Task**

Consider a seventh-grade science teacher in Ohio who needs a lesson and a grading rubric, both tied to state standards. She weighs Anthropic's Claude for Teachers against that need, one question at a time.

*Does it cover her state?* Yes. Anthropic says the Learning Commons connector lets Claude draw on academic standards in all 50 states, and Ohio is one of them.

*Is the coverage detailed enough?* She wants her rubric rows to track narrower skills than a whole standard describes. The connector goes down to the smaller learning competencies listed under each standard, which is the finer level she has in mind.

*Where would she begin?* The Teachers page pictured in Anthropic's changelog shows a "Plan a lesson" card and a "Build a rubric" card. Each offers "Try in chat," and the two card names match her two tasks.

*What kind of account is involved?* The changelog files Claude for Teachers under the Individual account type, with Claude as the product and Plugins as the feature.

*What is the training setting?* Anthropic states that training is off for verified teacher accounts. That statement would apply to her account once she is a verified teacher, the same status on which free access for US K-12 educators depends.